**An identifier, an explanation and a list of arguments**

To offer Claude a function that the application will run, a developer states what to call it, what it is for and what inputs it accepts. Anthropic's Python car insurance chatbot calls its function `"get_quote"` and explains it as "Calculate the insurance quote based on user input. Returned value is per month premium." The inputs are declared as an object with typed properties. Those three pieces go under the keys `name`, `description` and `input_schema` of one dictionary in the `TOOLS` list, which reaches the Claude API like this:

```python
response = self.anthropic.messages.create(
    model=MODEL,
    system=IDENTITY,
    max_tokens=max_tokens,
    messages=messages,
    tools=TOOLS,
)
```